An interrupted connector approval in a Claude Enterprise organization is not rolled back. Whatever was completed remains, including an enabled Connector and approved members, and sending the same request again completes the rest. The beta Approve Connector Request endpoint signals this possible partial state with a `503`. If the only unfinished step is removing the Connector Request Block, which can also be deleted directly, the `503` has the error code `block_not_removed`.